An engineering lead was deciding which Claude Code plugins to suggest to her front-end team and wanted some sense of how many people had already adopted a TypeScript tool before she recommended it. The claude.com marketplace listing for the TypeScript LSP plugin showed 212,522 installs. That figure appeared on the listing alongside a link to view the plugin's source, which her team could open to inspect the code. TypeScript LSP is a TypeScript/JavaScript language server that brings go-to-definition, find references and real-time error checking to Claude Code, so the install count gave her one number to weigh next to those features.